To route Claude API requests through a proxy from Node.js, the Anthropic TypeScript SDK takes a `dispatcher` inside its `fetchOptions` client option. The SDK relies on the built-in `fetch`, and on Node.js 22 and 24 that `fetch` is incompatible with the proxy agent from `undici` 8. Run `npm install undici@7` instead, and use version 7's `ProxyAgent` as the dispatcher:

```typescript
import * as undici from "undici";

const client = new Anthropic({
  fetchOptions: {
    dispatcher: new undici.ProxyAgent("http://localhost:8888")
  }
});
```